# Decision Guide: Should Claude Recommend a Workflow Plugin, and Which One?

This guide follows the claude-automation-recommender skill, which ships in the claude-code-setup plugin in anthropics/claude-plugins-official and has Claude analyze a codebase and suggest Claude Code automations.

**First question: does the situation call for a plugin?** The skill tells Claude to recommend installing one in any of four cases. The user may be setting up Claude Code for the first time. A team may want its workflows standardized. The user may need multiple related capabilities. Or the user may want to install automations from Anthropic's official repository or another shared marketplace.

**Second question: which signal is present?**

- *The project shows Git commits.* The recommendation is commit-commands, the official plugin for Git workflows. It provides two commands, `/commit` and `/commit-push-pr`.
- *The user wants automation rules.* The recommendation is hookify. Hooks are automatic actions, such as auto-formatting or auto-linting, and hookify creates hooks from conversation patterns.
- *The user is building plugins.* The recommendation is plugin-dev, which is made for building Claude Code plugins and contains skills for creating skills, hooks, commands and agents.

Both hookify and plugin-dev involve creating hooks, so the signal separates them: wanting automation rules points to hookify, and building a plugin points to plugin-dev.

**Third question: should Claude look past the catalog?** The skill's plugins reference covers only plugins from the official repository. For additional plugins from the community, it instructs Claude to use web search.